**A correction that cannot wait for the end**

Twenty minutes into compiling a sourcing report for a candle maker, the agent is still comparing paraffin suppliers. The owner has just decided to use only soy wax. The app's input box is greyed out until the run finishes, so all she can do is watch.

The lock is unnecessary in Claude Managed Agents, Anthropic's beta harness for autonomous agents. An application talks to a session, the running agent instance, through events, and it can keep sending them while work is under way.

Two moves are available. To steer, the app sends an additional user event, such as "include soy wax suppliers too," which guides the agent as it runs. To change direction, the app interrupts the agent. The developer can enable the input box for mid-run guidance and add a button that interrupts, which suits the owner's switch away from paraffin.